**The `order` parameter of List User Profiles**

`order` sets the sort direction on the Claude API endpoint `GET /v1/user_profiles`. It applies to whichever field the `order_by` parameter selects, either `created_at` or `name`. The default, `desc`, yields newest first for `created_at` and descending names for `name`. The other value, `asc`, yields oldest first for `created_at` and ascending names for `name`.

```http
GET /v1/user_profiles?order_by=created_at&order=asc
```